**Where did Bito's CEO see coding tools heading, and what part did he give Anthropic in that?**

Amar Goel, Bito's CEO, pointed to a shift from assistive tools to agentic systems that act on developers' behalf. Speaking of his company's coding agent in Anthropic's case study on Bito, he said, "Bito Wingman pushes the boundaries of 'coding' in 2025." On Anthropic's role, Goel said, "Anthropic's innovation and platform accessibility are crucial to Bito's mission to redefine developer productivity." The case study added that Bito and Anthropic aim to refine Claude's capabilities for software development together.